`Definition: <name>` is the line that opens every answer from the Common Room roi-attribution skill, followed by any overrides that apply to that question. The agreed definition itself is kept as text the user can paste into a later session. For window-wide questions, meaning a quarter or more or many reps, the skill sizes the rep actions before proposing the definition. That ordering avoids asking the user to confirm timing rules that can't be applied.